The `ncr-writeup` skill in Claude for Manufacturing has two rules for weak data when it scopes a nonconformance report (NCR). If traceability is incomplete and no lot was recorded, it widens the suspect scope, meaning the quantity of parts treated as possibly bad, and says why the scope had to widen. If the inspection export is stale or does not cover the run, it states this at the top. The reason the skill gives is that a containment scope computed from data that stops before the event is "wrong in the dangerous direction."